A developer working in VS Code may want Claude to reach a database, pick up additional features, or operate a web page in Chrome. The Claude Code VS Code extension covers all three needs. For reaching outside services, the mechanism is a Model Context Protocol (MCP) server. For added features, the mechanism is a plugin. For browser work, the extension lets Claude use the user's Chrome browser, started with `@browser` and a task in the prompt box.